**Which shell files `claude update` and `claude doctor` scan**

`claude update` and `claude doctor` are Claude Code commands that, as part of their run, read your shell configuration files to look for an outdated `claude` alias. The files they check are:

- `~/.zshrc`, or `$ZDOTDIR/.zshrc` when you have set `ZDOTDIR`
- `~/.bashrc`
- `~/.config/fish/config.fish`
- on macOS, whichever of `~/.bash_profile`, `~/.bash_login`, or `~/.profile` exists first, in that order

On macOS only one of those last three files is scanned: if `~/.bash_profile` exists, the other two are not read.